Claude Tag's warehouse service account at Anthropic, the identity under which its Slack analytics agent runs queries, is scoped to governed data only. As of August 2026, it could read the semantic layer's output tables and the curated marts that feed them, but not raw event streams, staging schemas or anything in a personal sandbox. In that deployment, when a question requires data outside the boundary, the agent says so rather than guessing. Anthropic's data team considers this the right user experience because data outside the governed layer hasn't been validated.